# Fewer calls or parallel calls: two levers in a Claude API code-search agent

Consider an agent on the Claude API that answers questions about a large codebase and searches it many times per question. Its developer can change how many tool calls Claude makes, or change how the harness (the developer's code that handles those calls) schedules them. The two levers sit in different places.

## The request

Two model parameters tune an agent. Adaptive thinking, `thinking: {type: "adaptive"}`, gives Claude control of when and how much to think. Effort, `output_config: {effort: ...}`, sets the tradeoff between thoroughness and token efficiency. Effort is the one tied to call count: lower values lead to fewer, more consolidated tool calls, with shorter preamble and terser confirmations. `medium` often balances the two goals well.

## The tool surface

Whether calls can run side by side depends on what the harness can see. A bash tool delivers shell commands as opaque strings, so the harness can't distinguish a `grep`, which is parallel-safe, from a `git push`, which is not. It therefore has to serialize them. Once the read-only `glob` and `grep` actions are dedicated tools, the harness can mark them parallel-safe.

Scheduling is one of four reasons to promote an action from bash to a dedicated tool. The others are a security boundary that calls for gating, staleness checks on writes, and rendering with custom UI. For an agent that only searches code, scheduling is the reason that applies first.